Kwame runs a travel agency's booking assistant, which often has a flight search open in one browser tab and a hotel listing in another. He worries that a keystroke meant for the hotel page might land on the flights, and he asks how an action knows where to go.

In the Claude Messages API browser toolset, the inputs for `hold_key`, `hover`, `javascript_exec` and `key` all accept a field named `tab_id`. It is an optional string or null, and it names the tab that the action should work on. When `tab_id` is omitted, the action defaults to the active tab. So an input such as `{ "text": "Escape" }` for `key` goes to whichever tab is active, and Kwame's way to target the hotel tab specifically is to include its id in `tab_id`.